A tour operator's engineer is filling in a renewal calendar for every credential the booking platform depends on. Two entries feed Claude reporting jobs, and she isn't sure which needs a date.

The key type decides. A Compliance Access Key (`sk-ant-api01-...`) is not created with an expiration date, so there is none to record. A Console Admin API key (`sk-ant-admin01-...`) can have one. Once that date passes, the Compliance API rejects the key with a 401, the type `authentication_error` and this message:

```text
API key has expired.
```

Retrying does not clear the error. The fix is to create a new key and move the job over to it. A Compliance Access Key can still fail with a 401 for other reasons: `API key has been deactivated.` appears if it was disabled or deleted, and `API key is invalid.` appears if the value sent is wrong.